# How to Call the Claude Messages API on Amazon Bedrock with curl

This procedure sends one message to Claude on Amazon Bedrock. It needs four environment variables: `AWS_REGION`, `AWS_ACCESS_KEY_ID`, `AWS_SECRET_ACCESS_KEY` and `AWS_SESSION_TOKEN`.

1. Post to `https://bedrock-mantle.$AWS_REGION.api.aws/anthropic/v1/messages`.
2. Have curl sign the request with AWS SigV4 (AWS request signing) through `--aws-sigv4`, using `bedrock-mantle` as the service name.
3. Pass the access key and secret key with `--user`, and the session token in the `x-amz-security-token` header.
4. Add the `Content-Type` and `anthropic-version` headers.
5. Write the model ID with the `anthropic.` prefix.

```bash
curl https://bedrock-mantle.$AWS_REGION.api.aws/anthropic/v1/messages \
    -H 'Content-Type: application/json' \
    -H 'anthropic-version: 2026-10-21' \
    --aws-sigv4 "aws:amz:$AWS_REGION:bedrock-mantle" \
    --user "$AWS_ACCESS_KEY_ID:$AWS_SECRET_ACCESS_KEY" \
    -H "x-amz-security-token: $AWS_SESSION_TOKEN" \
    --max-time 600 \
    -d '{
      "max_tokens": 1024,
      "messages": [{"content": "Hello, world", "role": "user"}],
      "model": "anthropic.claude-opus-5-5",
      "stream": false,
      "system": [{"text": "Today'\''s date is 2024-06-01.", "type": "text"}],
      "thinking": {"type": "adaptive"},
      "tools": [{
        "input_schema": {
          "type": "object",
          "properties": {
            "location": {"description": "The city and state, e.g. San Francisco, CA", "type": "string"},
            "unit": {"description": "Unit for the output - one of (celsius, fahrenheit)", "type": "string"}
          },
          "required": ["location"]
        },
        "name": "name"
      }]
    }'
```

Step 5 deserves care when a body is copied from another platform. The Bedrock call names the model `anthropic.claude-opus-5-5`, whereas the equivalent calls to Claude Platform on AWS and to Google Cloud (Anthropic managed) name it `claude-opus-5-5`.

The model ID is the only line of the body that changes among those three examples. All of them set `max_tokens` to 1024, turn `stream` off, supply `system` as an array of text blocks, request adaptive `thinking`, define `tools` with a `name` and an `input_schema`, and give curl the option `--max-time 600`.